`AWS_BEARER_TOKEN_BEDROCK`, `x-api-key` and `Authorization` are the three places where a bearer token (Amazon Bedrock API key) for Claude in Amazon Bedrock can go. The environment variable is for calls to `bedrock-mantle` through the client SDK:

```bash
export AWS_BEARER_TOKEN_BEDROCK="<token>"
```

The two headers are alternatives for direct HTTP requests, with the second written as `Authorization: Bearer <token>`. A direct request that carries a token is not signed, so leave out the `x-amz-security-token` header and cURL's `--aws-sigv4` and `-u` options.